A private equity associate has been handed a new company to cover. She needs a financial model put together from its public filings and market data, with her own assumptions included, and she needs it kept current afterward.

The matching template from Anthropic is Model builder. It builds and maintains financial models from three kinds of input: filings, data feeds, and analyst inputs. Her assumptions count as analyst inputs, and the upkeep she wants falls under maintaining the model.

Model builder belongs to the research and client coverage group of Anthropic's ten pre-built finance agent reference architectures. Each of these packages the skills, tools, and data connections for a workflow into a template, and her firm can customize that template to its modeling standards, data sources, and review steps. It can run as a plugin in Claude Cowork and the Microsoft 365 add-ins, or via Claude Managed Agents in the Claude Platform.